Dozens of SPIRE-identified jobs run in a film studio's post-production cluster, and the developer of a shot-list assistant has to say which of them may use the Claude API.

In Workload Identity Federation, a federation rule makes that choice by matching the `sub` claim of the JWT-SVID (SPIRE's signed token), which holds the SPIFFE ID. The ID is a URI string, and `subject_prefix` treats it as opaque text. Three forms are available:

- An exact value: `spiffe://prod.example.com/ns/inference/sa/worker`.
- A prefix with a trailing `*`: `spiffe://prod.example.com/ns/inference/*`.
- A Common Expression Language (CEL) `condition`, for more complex patterns.

The match should be as specific as the workload allows, so the single assistant gets the exact value. The wildcard fits only if every workload registered under that path should map to the same Anthropic service account.